A data analyst keeps an inventory of everything his team has added to Claude, and for each entry he records the tools it provides. A colleague has asked to add a connection to government statistics, so he needs the exact names for his list.

The USAFacts Government Data Connector, which connects Claude to government data organized and maintained by USAFacts, provides four tools according to its listing in the Claude marketplace:

```
call_source_tool
get_source
get_source_tools
list_sources
```

He copies the four names into the inventory as written. He also notes how the colleague will use the connector: by starting a prompt with "use usafacts" and then asking about a topic such as inflation, housing or federal spending.